Practitioners routinely disagree about US subject-matter eligibility under § 101, and a confident call from a non-specialist tends to age badly. Because of that, borderline questions under Alice/Mayo are flagged and sent to a specialist for review rather than settled during first-pass screening. Claude receives this instruction to defer from the invention-intake skill, which screens invention disclosures as part of the ip-legal plugin in Anthropic's claude-for-legal repository.